**Four Uses of Claude at Cox Automotive, Compared**

Anthropic's case study of Cox Automotive, an automotive services and technology provider, describes three products and one internal process that generate content with Claude in Amazon Bedrock.

| Use | What Claude generates | What it draws on |
|---|---|---|
| VinSolutions CRM | Personalized emails and texts from dealers to consumers | Real consumer shopping interests |
| Autotrader Private Seller Exchange (PSX) | Used vehicle listing descriptions for peer-to-peer sales | Seller input combined with verified vehicle data |
| Dealer.com managed services | SEO-optimized blog posts and landing pages for dealer websites | Cox Automotive's vehicle knowledge, for technical accuracy |
| Internal data governance | Comprehensive descriptions of datasets in the enterprise data platform | Sparse metadata |

The four differ in audience. VinSolutions CRM, a customer relationship management product, writes to individual car shoppers on a dealer's behalf and verifies vehicle information against Cox Automotive's proprietary database. PSX serves consumers selling to other consumers and keeps human review and editing in the process. Dealer.com produces content tuned for search engine optimization (SEO) that previously took multiple days to produce manually; it preserves each dealership's unique voice and can be tailored for specific audiences. The governance work is aimed inward, at Cox Automotive teams that need to understand and use data assets.

One practice is common to all four. In each case, Cox Automotive's systems present the AI-generated content to the user for validation and acceptance, which adds a layer of oversight for accuracy.